**Q: Disabled Admin API key. Can I re-enable it with the enable endpoint?**

You can't. A disabled Admin API key can be turned back on only in the Console, so open the Console and re-enable it there.

The Claude API's Enable API Key endpoint (`POST /v1/organizations/api_keys/{api_key_id}/enable`, in the beta organization API) turns disabled API keys back on and sets their `status` to `active`, but Admin API keys are an exception to what it handles. If you are writing automation that re-enables keys, treat Admin API keys as a manual Console step. The endpoint also can't bring back a key that is archived or expired.